Something is wrong in a grant-writing assistant built in Ruby: the upload of a proposal seems to succeed, yet the stored file holds only a few characters instead of the proposal. The code passes the filename `"proposal.pdf"` as an ordinary string.

This is a pitfall of the Claude Files API in the Anthropic Ruby SDK (1.64.0 or later, no beta header). A plain `String` given to `client.files.upload` is uploaded as the file's contents. It is not opened as a path, so the text of the filename is what got stored. To upload the file on disk, the path is wrapped in `Pathname(...)`:

```ruby
require "pathname"

file = client.files.upload(
  file: Anthropic::FilePart.new(Pathname("proposal.pdf"), content_type: "application/pdf")
)
```

The ID in `file.id` now refers to the PDF itself.